Every ten seconds, an employee-onboarding tool asks whether its Claude Managed Agents session needs a human. The developer would rather be told.

Subscribing an HTTPS endpoint to the `session.status_idled` webhook, in the Console under Manage -> Webhooks, replaces the loop. Anthropic POSTs this event when the agent is awaiting input: a tool approval, a custom tool result, or the next message. The same event fires when the session has paused at its session budget, so an idle notice does not always mean that a reply is wanted. One gap remains: with async tools, the event might not fire for a call that waits on you.

This Python SDK handler verifies the raw body and fetches the session:

```python
event = client.beta.webhooks.unwrap(
    request.get_data(as_text=True),
    headers=dict(request.headers),
)
data = event.data
if data.type == "session.status_idled":
    session = client.beta.sessions.retrieve(data.session_id)
    notify_user(session)
```